A budget analyst named Tunde signs in to one Claude app on a new laptop, then signs in to Claude Desktop from the same browser a minute later. His agency's login service opens and asks which account he wants, and he wonders whether something broke.

This matches a change in Claude for Government release 2026.09.22.1. From that release, a Claude Desktop sign-in that came right after another app sign-in in the same browser went through the identity provider, the agency's own login service, and the member could be asked which account to use. Tunde picks his work account and continues.

The same release updated the device sign-in approval page. It began naming the application that asked to sign in, and warning when the request came from a different network address than the browser. Tunde can read both before he approves.